**I filtered the simulator action events for `sdk_host.decision` = "reject" to find blocked calls and got zero rows. Was nothing blocked?**

An empty result proves nothing here. On Claude Code's `claude_code.host.mobile_simulator.action` OpenTelemetry event (v2.1.213 or later), which records actions handled by Claude Desktop's built-in iOS Simulator tools, `sdk_host.decision` is a constant: it is always `"accept"`. That holds even when the simulator tool itself refuses the call, for example because the call targets a device that the user didn't allow.

Calls that Claude Code rejects by permission policy are found in another place. Query Claude Code's tool decision events with `decision: "reject"`. Simulator calls that Claude Code rejects are among those that don't send the simulator action event at all.